Nothing looks wrong with `*.example.com`, but a stage-lighting rental firm can't register its inventory key for that wildcard. Another team had earlier blocked one method on `admin.example.com`, port 443, in a different Bundle.

The Claude Tag API (beta, Claude Enterprise organizations only) refuses any `allowed_hosts` host or wildcard that overlaps a block entry for port 443 in any of your Bundles, even when the block covers only some methods or paths. Naming the exact host, `inventory.example.com`, avoids the overlap.

Several other entries are refused too:

* An IP address, or a name with no dot
* A host with a scheme or port
* `*` alone
* A `*.` entry spanning unrelated owners, such as `*.com` or `*.github.io`
* A host that no credential can reach, such as one of Anthropic's own

If the API refuses any field of an add request, it stores nothing.